A developer who wants a faster, cheaper Claude agent can compare two options that Anthropic measured. The milder one, tested with Claude Opus 5.5 at `medium` effort, tells the agent that time matters and shows the elapsed time with each request. The option with larger savings in both time and money, and the larger loss in score, is lowering the effort setting to `low`.